**Q: I wrapped my timer around the whole call-with-retry helper, since that's what the code waits for. Fine for the latency column in a Claude API eval?**

Move the timer inside the helper. Wrapped around the outside, it captures failed attempts and the backoff sleeps between them, so whichever variant happened to hit more transient errors looks slower, even though the model had nothing to do with it. The model-latency column should time only the final successful request, with client-side retries and backoff excluded. If the end-to-end wait matters to you as well, record total wall-clock time as a separate figure and keep it out of the model-latency number.